Server-Sent Events, abbreviated SSE, carry responses in real time from the server to the client in a customer support chatbot built on Claude. They are an optional characteristic of the HTTP service that wraps the chatbot's code for deployment. The benefit is a smooth, interactive experience when working with large language models (LLMs) such as Claude, since the response is streamed to the customer's side of the conversation.